**The client-review Skill: An Overview**

Anthropic's anthropics/financial-services repository on GitHub collects reference agents, skills and data connectors for financial-services work. One of its plugins, meeting-prep-agent, contains a skill named client-review. A skill here is a file of written instructions (SKILL.md) that Claude follows for a particular task. This one prepares wealth-management client review meetings. It pulls account data together into a concise, meeting-ready format that holds a portfolio performance summary, an allocation analysis, talking points and action items.

The skill is meant for use ahead of three kinds of meeting: quarterly reviews, annual checkups and ad-hoc client meetings. It triggers on the phrases "client review", "meeting prep for [client]", "quarterly review", "prep for [client name]" and "client meeting".

Once triggered, it moves through six steps in order:

1. Client Context
2. Portfolio Performance
3. Allocation Review
4. Talking Points
5. Proactive Recommendations
6. Output

The first step gathers facts about the client, the second and third analyze the portfolio, the fourth and fifth turn the analysis into an agenda and suggestions, and the last assembles the deliverables.

Those deliverables number five. Claude produces a one-page client review summary as a Word document or PDF, a performance table with benchmarks, a pie chart that shows current against target allocation, a list of recommended action items, and a meeting agenda. The repository's README states that its agents draft work product for review by a qualified professional and that every output is staged for human sign-off.